**How to find and fix an N+1 query regression, following INC-2101**

INC-2101 is a fictional cart latency incident, dated 2026-02-11, that ships as a sample record with Anthropic's "Ship Your First Managed Agent" workshop. It concerns an N+1 query regression, meaning a code change that turns a single batched database query into a query per item. The steps below follow what the record's made-up team saw and did.

1. **Count identical SQL lines per request id.** A request id identifies one request, so it shows how many queries that request made. In INC-2101 the same line, `SELECT ... WHERE cart_id = ?`, was repeated 10 to 20 times under each request id.

2. **Check when the repetition began.** The repeated lines in INC-2101 started at the deploy timestamp, which points attention at the code that was deployed then.

3. **Look for a query that moved into a loop.** The root cause on record is commit 5d0c7aa. That refactor took a batched `cart_items` query and placed it inside a per-cart loop, so a request that had made one query now made one for each item. The visible cost was in cart p99 latency, the 99th-percentile response time.

4. **Revert the offending commit.** The team in the record fixed the incident this way, and recovery took four minutes.

5. **Track the preventive work.** INC-2101 names a follow-up: a query-count regression test in CI (continuous integration) for the checkout and cart handlers, owned by storefront. The record describes it as a follow-up that never shipped and lists it as "Still open as of April."